Printing Claude's reasoning, next tool call, and text separately means sorting response blocks by `block.type`. Non-empty `"thinking"` blocks give `block.thinking`, `"tool_use"` blocks give `block.name`, and `"text"` blocks give `block.text`. Below, `tools` holds your tool definitions. `messages` holds the user question, the assistant `tool_use` response, and a user `tool_result` whose `tool_use_id` matches that call. This is the Python SDK pattern for reading interleaved thinking from Claude Opus 5.6 through the Messages API.

```python
client = anthropic.Anthropic()

response = client.messages.create(
    model="claude-opus-5-6",
    max_tokens=16000,
    thinking={"type": "adaptive", "display": "summarized"},
    tools=tools,
    messages=messages,
)

for block in response.content:
    match block.type:
        case "thinking" if block.thinking:
            print(f"Thinking: {block.thinking}")
        case "tool_use":
            print(f"Tool call: {block.name}")
        case "text":
            print(block.text)
```